**Customers keep asking "where does it say that?" when our Claude-powered bot answers questions about returns. Can the Claude API back up its answers somehow?**

Yes, the feature you want is citations in the Claude API. When your app sends a document with citations turned on, Claude's answer arrives with quotes from that document, plus the location of each quote. Say a shopper asks about an opened blender and Claude replies, "You can return an opened blender within 15 days." The answer also carries the policy's own sentence: "Opened blenders can be returned within 15 days." The shopper can confirm the rule, and your team can check that the policy really says 15 days. Citations fit any case where people need to see where an answer about your documents comes from.